**Q: Since the repo is claude-agent-sdk-demos, I assume `context.callAgent()` in the email-agent demo starts a multi-turn agent session. Does it?**

It makes a single request instead. In the email-agent demo, `callAgent(options)` is the method a TypeScript listener (an event-driven email script) uses to ask a Claude model a question. It creates a client from `@anthropic-ai/sdk`, reading the key from the `ANTHROPIC_API_KEY` environment variable:

```typescript
const Anthropic = require("@anthropic-ai/sdk");
const anthropic = new Anthropic({
  apiKey: process.env.ANTHROPIC_API_KEY
});
```

It then calls `anthropic.messages.create` with `max_tokens: 4096` and sends `options.prompt` as one user message:

```typescript
messages: [{ role: "user", content: options.prompt }]
```

No other message is included, so put the details you want analyzed, such as the email's subject and body, into the prompt text.